**Every prompt I send in Claude Code ends with "and please keep it short." I'm tired of typing that. Is there a way to say it once?**

Yes, set an output style. An output style is a set of instructions that changes how Claude responds and works with you across a whole Claude Code session, so the request doesn't need repeating in each prompt. For shorter replies, the built-in Concise style is the match. Other built-in styles handle other standing requests: Explanatory attaches an explanation to each change, and Proactive has Claude begin work without asking routine questions.